**The model in use when a subagent goes to the background**

A subagent can change models before Claude Code moves it to the background. Starting with Claude Code v2.1.212, the `Agent` tool result for such a task reflects that change: it reports whichever model was active at the backgrounding transition. Python Agent SDK code finds the value in `resolvedModel` on the output whose `status` is `"async_launched"`. The same key on the `completed` variant means something else, namely the model the subagent started on.

```python
{
    "status": "async_launched",
    # ...
    "resolvedModel": str | None,  # model at the backgrounding transition
}
```